# Questions from a new teammate about risk detection alerts and the console

These answers apply to risk detection on a self-hosted Claude Managed Agents server. Risk detection is a daily review of agent sessions that reports risky behavior, such as prompt injection or sandbox escape.

**What reaches my inbox?**
Once email is set up, you are notified when a daily check finds high-risk sessions or pauses an agent. Setting it up means connecting a mail server to the self-hosted server one time.

**I expected an alert about a high-risk session and got nothing. Is there help for that?**
Yes. An email that never arrived is a problem that the risk detection troubleshooting guide addresses directly, so start there.

**Where do I click Run check?**
The button is in the console on your own server, and it runs a check right away.

**How do people get into that console?**
Sign-in has to be set up. The steps are in the guide called "Use the console on your server".

**My colleague and I want to know what each of us can view. Where is that explained?**
The same console guide describes who sees what. A separate guide, "Data and access in self-hosted Claude Managed Agents", answers the broader questions of what leaves your network and who can reach the server.

**What does a finding tell me?**
Each finding shows what the agent did, the evidence, and a recommended fix. The reviews are calls to Claude Haiku 5.5 through your inference provider. Claude Haiku 5.5 can flag a session by mistake or miss a risky act, so read the evidence.

**Do reviews disappear when I delete a session?**
No. Reviews stay in your database after the session is deleted.